An invalid or expired access token and a meeting that cannot be found are the two failures worth a specific message when requesting `https://api.zoom.us/v2/meetings/{meetingId}`, as the partner-built Zoom plugin for Claude in anthropics/knowledge-work-plugins handles it. HTTP 401 signals the token problem and HTTP 404 the missing meeting, while every other error passes on to the caller through `throw error;`. This logic belongs to the `getMeetingDetails` sample in the guide "Meeting Details with Event Subscription", which raises these errors:

```javascript
throw new Error('Invalid or expired access token');
```

```javascript
throw new Error(`Meeting ${meetingId} not found`);
```